The founder of a small tutoring app is adding Claude to her product through Claude Platform (API). She has read that supported Claude models put invisible watermarks in text and attach Content Credentials (signed C2PA provenance metadata) to supported files, and she assumes this settles any transparency question for her app.

That assumption skips a step. Anthropic signed the Article 50(2) Code of Practice on Transparency of AI-Generated Content under the EU AI Act, and Claude's marking puts Anthropic's commitments into practice. Anyone who deploys Claude in their own product should make an independent assessment of what Article 50 requires of their products and services. She therefore reviews her tutoring app against Article 50 as a task of her own, keeping in mind that some platforms or features may not support certain marking types.